**My workflow needs a different `tool_choice` on some steps. Do I have to give up caching?**

*Claude API with prompt caching. Hit rate dropped to nothing once I started switching it.*

Not necessarily. A `tool_choice` value that varies between requests is a likely cause of every request being a cache miss, and you have two ways out. The simpler one is to keep `tool_choice` stable across requests. If your steps really need different values, place the `cache_control` breakpoint, the marker you use for prompt caching, before the point of variation.

Should the misses continue, check the thinking configuration and `output_config.effort`. Varying those causes the same symptom, and the fix for them is to hold them constant for the life of the cached conversation.